**Claude Tag needs to `curl` two specific hosts from one Slack channel. What's the narrowest way to allow that?**

Add each host as a domain that applies to the channel. Channel sessions deny outbound network access by default, and Agent Proxy lets a command's request through once an allowed domain covers the host. One way is to open the page of a bundle (a group of access items applied to places such as channels) that applies to that channel and use **Add > Domain**. If a host is a credential-bearing service, set it up as a connector instead of a domain entry. Test in a new thread. Domain entries don't clear the fetch tool's "blocked by the network egress proxy" message in an Anthropic-hosted environment.